Say a Claude API turn requests three file writes and the second points outside the project. A Python manual tool loop still executes the first and third, provided they pass their checks, and logs an error `tool_result` for the second. Invalid input is handled the same way. Once every `tool_use` block has an outcome, the loop appends `{"role": "assistant", "content": response.content}` to `messages`. One user message follows, holding successes and errors together: `{"role": "user", "content": tool_results}`. The list collecting those per-block outcomes is `tool_results`.